**What a play contains**

A play in Claude Academy's AI-native SDLC (software development lifecycle) playbook covers five things: what changes, getting started, concrete steps for implementation, governance considerations, and how you measure whether it worked. Each play also names its dependencies under the heading "Prerequisites," and the playbook's dependency graph further illustrates those relationships.